**The Monitor tool in Claude Code**

Monitor is a built-in Claude Code tool that lets Claude watch something in the background and react when it changes, without pausing the conversation. You can ask Claude to:

- tail a log file and flag errors as they appear
- poll a PR or CI job and report when its status changes
- watch a directory for file changes
- track output from a long-running script you point it at
- connect to a WebSocket feed and report each message as it arrives